Opening a second terminal with a fresh Claude Code session keeps a repeating job from dragging a long conversation with it, which is the approach Lydia Hallie advises in "Maximizing the value of your Claude Code sessions." Each repetition is a complete turn in whichever session created it and sends that session's entire history. A gap of over an hour since the previous turn adds a prompt cache miss on top. The command that fires these unattended turns is `/loop`.